# Design note: three hooks behind a command that opens a pane

A Claude Code mod is a plugin whose JavaScript code file exports `register(on)`. Inside it, `on` takes an event name, optionally a filter as the second argument, and a hook function. A slash command that opens a pane splits across three hooks, each with one job.

```javascript
const PANE = 'hello-tabs'

export function register(on) {
  on('session.start', async ($, e, next) => {
    await $.command.register({ name: 'hello-tabs', description: 'Open the hello-tabs pane' })
    return next(e)
  })

  on('command.run', { command: 'hello-tabs' }, async ($) => {
    await $.ui.open({ id: PANE, title: 'Hello tabs', focus: true, closeOnEscape: true })
    return {}
  })

  on('ui.render', { component: 'Pane' }, async ($, e, next) => {
    if (e.requestId !== PANE) return next(e)
    const { Box, Text } = $.ui.resolve(e)
    return Box({ flexDirection: 'column', children: [Text({ children: ['Ready'] })] })
  })
}
```

**Setup: `session.start`.** Claude Code runs this hook ahead of the first prompt and repeats it after a reload. That timing suits registering `/hello-tabs` and loading saved state. No filter is passed, and the hook finishes with `return next(e)`.

**Opening: `command.run`.** The filter `{ command: 'hello-tabs' }` ties the hook to one command. The `$.ui.open` options give the pane keyboard control (`focus: true`) and allow Esc to dismiss it (`closeOnEscape: true`). Because the hook returns `{}`, nothing is printed in the transcript.

**Drawing: `ui.render`.** Opening and drawing are separate steps. The `$.ui.open` call only declares that the pane exists, and Claude Code follows it by firing `ui.render` to get the content. The filter `{ component: 'Pane' }` limits this hook to panes, so all knowledge of what the pane looks like lives here.